**The sample loan application in the Form Completion Assistant guide**

The sample loan application in the Zoom plugin's Form Completion Assistant guide (Anthropic's knowledge-work-plugins repository) has four steps and illustrates selective masking. Step 2, Identification, masks both of its fields, SSN and date of birth. Step 3, Financial Information, is partially masked: bank account and routing numbers are hidden, while income and employer remain visible. Every masked field, marked with the `pii-mask` class, is followed by a note for the customer.

```html
<input name="employer" placeholder="Employer Name">

<input name="accountNumber" class="pii-mask" placeholder="Bank Account Number">
<small>🔒 This field is hidden from support agents</small>
```